The best-scoring prompt for a fitness coaching chatbot came out of a loop that worked on a temporary copy of the file. When the developer tries to apply the winning diff to the repository, it fails, because every path in it points at the scratch folder.

In eval hill-climbing (`/claude-api hillclimb`), where a Claude-powered app is changed and re-scored on a fixed eval each round, the diff in `vN/change.patch` (`vN` being the round's directory) is cut against the real source paths. It is not cut against a scratch copy under `.claude/hillclimb/`. Each hunk then reads as an edit the developer can apply directly to the repo. If the loop does iterate on a temporary copy, the original file is the one diffed.

The same patch is what the full report viewer shows: clicking a variant row in Summary opens it in the diff drawer.